**`GET /services/data/` and `GET /services/data/vXX.0/` in the Salesforce REST API**

`GET /services/data/` is the Salesforce REST API discovery call that takes no version segment. It lists every API version that the org supports. Adding a version, as in `GET /services/data/vXX.0/`, changes the answer to a list of the resources available for that version. The Salesforce reference in Anthropic's claude-tag-plugins repository calls this second request a good authentication sanity check.

```
GET /services/data/          # available API versions
GET /services/data/v66.0/    # resources for this version
```